An administrator who wants a device to run only standard Claude Desktop, with claude.ai sign-in and with any inference provider or bootstrap keys ignored, sets `deploymentMode` to `1p` in the managed source. One who doesn't want the key to restrict the device can leave it out or write `any`, since the two are equivalent. On devices where switching is possible, standard Claude Desktop and Claude Desktop on third-party inference share some data locally. The key needs version 4.16336.0 or later.